**Where to find which tool Claude wants and with what arguments**

The tool's name, its input object and a unique identifier such as `toolu_01A09q90qw90lq917835lq9` all arrive together in the content of a Claude Messages API response, as `name`, `input` and `id`. There can be more than one such block when Claude calls client tools (tools that your own code executes). Both the block's `type` and the response's `stop_reason` have the value `tool_use`. In Python, with `response` from `client.messages.create`:

```python
for block in response.content:
    if block.type == "tool_use":
        print(block.id, block.name, block.input)
```